**Which Managed Agents endpoints take the `event_deltas[]` parameter? Only the main session stream?**

Two endpoints take it. `event_deltas[]` is the query parameter that opts a connection into live previews, meaning assistant text delivered while the model is still generating. Both Claude Managed Agents stream endpoints accept it:

- The session-level stream, `GET /v1/sessions/{id}/events/stream`.
- The stream of an individual session thread, `GET /v1/sessions/{sid}/threads/{tid}/stream`.

Choose by which thread you want to watch. Previews on the session-level stream cover the primary thread, and previews on a thread's own stream cover that thread. The thread endpoints are beta-gated, so a request without the managed-agents beta header gets a 404.